An amateur observatory's telescope-scheduling agent sends captures larger than 1920x1080, and they are accepted. Its developer plans longer nightly runs and wants to know whether image number twenty-one changes anything.

It can. On the Claude API, a request containing more than 20 images puts a stricter limit on the width and height of each image. Screenshots for the computer use tool that are 1920x1080 or smaller fit within it. If the observatory's captures exceed the stricter limit, they should be resized before they are first sent, so the resize belongs in the capture handler from the opening turn. Where the loop prunes (removes older screenshots) and the captures stay above the stricter limit, it has to prune often enough that requests hold 20 or fewer images.